**My plugin works. Where do I put it so ordinary Claude users can find it, and is that only for paying customers?**

Submit it to Anthropic's directory, found at claude.ai/directory. The directory is the catalog inside Claude where people discover and add plugins and connectors. It isn't restricted to paid plans: once your plugin is listed, people on the Free, Pro, Max, Ultra, Team, and Enterprise plans can add it on claude.ai. Your listing won't appear the moment you submit, because Anthropic checks every submission first. If the plugin is meant only for your own organization, rolling it out to the organization is a separate path from a directory listing.